**Once Claude has the values, what's the actual fill step in the PDF Viewer plugin, and do I get to check it?**

In the AI-assisted approach of Anthropic's `/pdf-viewer:fill-form` command, Claude calls the `interact` tool with the `fill_form` action and passes the values as a list of name and value pairs:

```
fields: [{name, value}, ...]
```

After filling, Claude calls `interact` again with `get_screenshot` for each page it filled. It shows you those screenshots and asks you to confirm the values or edit them. So yes, a review step is part of the procedure: the command ends with the user seeing the filled pages rather than with a bare success message.